Between two calls, an M&A partner has a few seconds to judge how a diligence review went. She wants to know how many problems are serious and how many need attention in the next few days.

In a dashboard built to the Claude for Legal dashboard template, from Anthropic's claude-for-legal repository, the summary stats line answers her. It sits directly under the title and holds the counts that matter, color-coded. The template says, "This is the most valuable line. Make it scannable." Its sample reads:

```
40 findings: 🔴 3 blocking · 🟠 8 high · 🟡 15 medium · 🟢 14 low — 6 due this week.
```

The line gives a total, then counts by severity (red for blocking, orange for high, yellow for medium, green for low), then how many items are due this week.